**Code Review, PR Steward, and Claude Approvals compared**

Anthropic's Claude Ship, announced on November 23, 2026, divides the handling of a pull request (PR) among three components, each responsible for one step.

| Component | Status at launch | Step it handles |
|---|---|---|
| Code Review | Generally available | Review |
| PR Steward | Beta | Fixes |
| Claude Approvals | Beta | Approval decision |

**Code Review finds problems.** It reads the pull request against the codebase through multiple lenses. Findings are gathered, adversarially verified, categorized, and posted on the PR. The depth is set per repository as Quick, Standard, or Deep.

**PR Steward repairs them.** Its job is to keep the PR green. It responds to failing CI checks, merge conflicts, and review feedback, whether that feedback comes from Code Review, another review tool, or a team member. By design it does not approve or merge. Each push it makes is followed by a comment explaining what changed and how to undo it. A developer redirects it by commenting `@claude` with an instruction, and `@claude stop` makes it step back.

**Claude Approvals decides.** It applies an approval policy that the team writes as a file in the repository, which Anthropic likens to a smarter CODEOWNERS file. Where the policy permits, Claude approves routine changes on its own; for certain scenarios it can require deeper human sign-off. The signals it weighs can include Code Review findings or classifiers that the team defines in natural language.

Fixing and approving are therefore held by separate agents. Anthropic cautions that Claude Ship as a whole uses AI and may miss bugs, security vulnerabilities, or other issues.